**Q: Which reference docs ship with plugin-dev's command-development skill, and how long are they?**

The skill, which guides the creation of Claude Code slash commands, has seven reference files holding its detailed specifications. Their approximate lengths are:

- frontmatter-reference.md: ~1,200 words
- plugin-features-reference.md: ~1,800 words
- interactive-commands.md: ~2,500 words
- advanced-workflows.md: ~1,700 words
- testing-strategies.md: ~2,200 words
- documentation-patterns.md: ~2,000 words
- marketplace-considerations.md: ~2,200 words

By those figures, interactive-commands.md is the longest and frontmatter-reference.md is the shortest. The skill lives in the plugin-dev toolkit of the anthropics/claude-plugins-official GitHub repository, and Claude loads its references as needed based on the task.